**My project is stuck and I'm unsure whether to keep going. Does Anthropic's Bio-Research plugin help with that, or is it only for data analysis?**

It does address that. The Bio-Research plugin's Scientific Problem Selection skill is a systematic framework for choosing research problems, built on Fischbach & Walsh's framework. It includes 9 skills of its own, covering ideation, risk assessment, optimization, decision trees, adversity planning and synthesis. In the plugin's Research Strategy workflow, the framework is used to troubleshoot a stuck project like yours, to pitch a new idea, or to evaluate strategic decisions.